Claude Opus 5.6 and Claude Sonnet 5.6 have the same knowledge cutoff, October 2026. A knowledge cutoff is the date up to which a model's training data runs, so both models were trained on data up until that month. Either one may be unaware of events or information that came after October 2026, and may not have accurate information when asked about them.